`claude.googleapis.com` is the Google Cloud service that defines the permissions for Claude Models on Google Cloud (Anthropic managed). Access control runs through Google Cloud IAM (Identity and Access Management), and each API route requires exactly one permission from this service. `POST /v1/messages`, for instance, requires `messages.create`. A caller that lacks the permission for the route it calls gets an HTTP 403 error from Google Cloud.